**Q: When Claude refuses, our chat app lets the user reword the question and appends it as the next turn. Does that carry over to Messages API message threads?**

It doesn't. A message thread (beta, header `message-threads-2026-08-12` on every request) is a conversation that the API stores for a short time, and you normally extend it with continue requests. After a response with `stop_reason: "refusal"`, don't continue that thread. A thread is append-only, so the turn behind the refusal can't be edited in place.

Change your own copy of the conversation instead, either dropping the turn that led to the refusal or putting the reworded version in its place. Then send the result as a new request with `"thread": {"type": "create"}`. If you use the SDK's thread helper, it handles refusals this way for you.